**Q: Several Anthropic orgs under one parent. CMEK attached in one. Do the siblings get Access Transparency too?**

They don't. Attaching a customer-managed encryption key (CMEK) can turn on Access Transparency, the record of human access to your covered content by Anthropic personnel, but the effect stops at the organization where the key was attached. Other organizations that share the same parent organization aren't switched on by that attachment.

Suppose a parent has one organization for production and another for research, and you attach a key in production. Whatever that step enables in production, it does nothing for Access Transparency in research. This holds even on Claude Enterprise, where attaching a key enables the feature for the whole organization: "whole" refers to that one organization.